**Our firewall already allows gmailmcp.googleapis.com, so attachments in Claude Desktop should just work, right?**

Not yet, because that host covers only Google's Gmail MCP server itself. Claude Desktop reads the attachment from a second host, `gmail.googleapis.com`, so devices need outbound HTTPS access to both:

- `gmailmcp.googleapis.com`, the Gmail MCP server
- `gmail.googleapis.com`, where the attachment is read

This applies to Claude Desktop 19.56994.0 or later, deployed on third-party inference with a `managedMcpServers` entry for the Gmail server. Network access is one of three things to set up: the Gmail API must also be enabled in your Google Cloud project, and the `toolPolicy` must not block `get_message` or `download_gmail_attachment`.